# Design note: what changes under the Enterprise Admin Console

Claude Desktop on third-party (3P) can receive its configuration from the Enterprise Admin Console, and three behaviors differ when it does.

## Model catalog

The model catalog is a signed download from `downloads.claude.ai` that labels the model picker. The app fetches it at launch and again every 5 to 15 minutes, even on devices installed with the offline installer.

Organizations outside the console can turn the fetch off or use a mirror. A console-configured app never fetches the catalog before version 20.10192.0. From that version it does, and the console offers neither an off switch nor a mirror. What the console's settings say about a model takes priority over the catalog.

A blocked catalog request affects nothing else. Sessions start as usual, and the picker retains the names and effort options that the app last fetched or shipped with.

## Website icons

From version 20.10192.0, the app asks Google for an icon for each website that Claude cites or finds in a web search. The request names the main domain, such as `example.com`, and omits the page's address. Intranet hosts and other names without a public domain cause no request.

A HIPAA-ready organization on the console sends none of these requests. For any other organization that handles protected health information, stopping them requires `disableNonessentialServices` set to `true`.

## Drawings and charts

Claude can normally draw charts, diagrams, and question forms in conversations (version 19.9903.0 or later). In a console-managed organization that is HIPAA-ready, Claude doesn't draw. In one that has zero data retention, Claude Code's chart tool is off.